**Q: A colleague told me that web search through the TinyFish plugin is free. Is that so, and what does it cover?**

Your colleague is right about the `tinyfish-research` component. The TinyFish listing in the Claude marketplace describes it as default, free web search and page reading with TinyFish. It searches the web for current information, news articles or research papers, and it reads pages as well as finding them. The listing also says `tinyfish-research` is "faster and more token-efficient than built-in search and fetch." That comparison is the listing's own claim about TinyFish, and the word "free" appears in its description of this particular component.